**Zoom Meeting SDK errors 503 and 504**

`MEETING_FAIL_APP_CAN_NOT_ANONYMOUS_JOIN_MEETING` is error 504 in the Zoom Meeting SDK. It means that anonymous joins are not allowed, and the app must provide a ZAK token or an OBF token to join. `MEETING_FAIL_USER_LEVEL_TOKEN_NOT_HAVE_HOST_ZAK_OBF` is error 503. It means that an app using a privilege token to access raw data must also provide an OBF token authorized by the host. The partner-built Zoom plugin in anthropics/knowledge-work-plugins lists both in its Windows Meeting SDK troubleshooting guide, which covers SDK v6.7.2.26830.